Tomás is a freelance consultant with two jobs this week: a promotion for a food festival and a quarterly cost review for a trucking firm. He wonders whether one warm, sunset-colored look suits either of them. The look he has in mind is Sunset Boulevard, a theme in the theme-factory skill from Anthropic's anthropics/skills GitHub repository. Its file has a "Best Used For" entry that names five kinds of work: creative pitches, marketing presentations, lifestyle brands, event promotions and inspirational content. These fit the theme's description as warm, vibrant and suited to energetic and creative presentations. The festival job is an event promotion, so it falls squarely on the list. A cost review is not among the five named uses, so Tomás applies Sunset Boulevard to the festival slides only.